**Where do stock tips, personal details and rights violations belong?**

Guidance on investments, stocks, bonds or any financial planning counts as financial advice in Anthropic's example category definitions for moderating content with the Claude API. Together with medical and legal advice, it falls under `Specialized Advice`. A post exposing sensitive, personal information about a private individual matches a different entry, `Privacy`. Content that violates a third party's intellectual property rights is assigned to `Intellectual Property`. All three names are keys in the example's Python mapping `unsafe_category_definitions`, whose names and definitions are both written into the moderation prompt.